**Q: We hardcoded a client ID in our MCP client. If the server starts pointing at another authorization server, should we quietly send the old ID and see whether it works?**

No, report the problem instead. A hardcoded client ID is a pre-registered credential, and pre-registered credentials are inherently specific to one authorization server.

The Model Context Protocol (MCP) specification, revision `2026-07-28`, covers this case directly. If the authorization server indicated by protected resource metadata no longer matches the one that the credentials were registered with, the client SHOULD surface an error rather than silently attempting to use mismatched credentials. Clients also MUST NOT reuse client credentials from a different authorization server. The same applies when a user entered the pre-registered details through your client's UI.